**Worked example: interpreting a `work_queue_stats` response**

Suppose you run a self-hosted environment for Claude Managed Agents (beta, header `managed-agents-2026-04-01`), where your own workers claim work items from a queue. Your operations tooling calls `GET /v1/environments/{environment_id}/work/stats`, or `ant beta:environments:work stats` in the CLI, and gets this back:

```json
{
  "type": "work_queue_stats",
  "depth": 0,
  "pending": 0,
  "oldest_queued_at": null,
  "workers_polling": 0
}
```

A `depth` of 0 says that nothing is waiting to be claimed. A `pending` of 0 says that no worker holds a claimed item that it has yet to acknowledge. Since both groups are empty, there is no oldest item to report, and `oldest_queued_at` is `null`. The last field deserves attention: no worker has polled in the past 30 seconds.

An hour later, `depth` reads 12 and `pending` reads 0. Twelve items are unclaimed. This is the number to scale the worker fleet on, or to raise a backlog alert from. `oldest_queued_at` now holds a timestamp, and comparing it with the current time tells you how long the oldest item has waited.

In a third reading, `depth` is 0 but `pending` has been 1 on every check for several minutes. `oldest_queued_at` still has a value, because it covers claimed-but-unacknowledged items as well as unclaimed ones. The worker helpers acknowledge an item before they process it, so `pending` normally sits near zero. A non-zero value that lasts points to a worker that stalled between the claim and the acknowledgment, and that sustained condition is what to alert on.